**Q: I read that ABC Legal's AI agents get better from Slack feedback. Does every one of their agents work that way?**

No. According to Anthropic's August 17, 2026 customer story, most of the Claude Managed Agents at ABC Legal, a U.S.-based legal document delivery company, are single-task runners. Nobody grades their output, so they work alone. The feedback loop applies only to agents that collect graded human feedback. For those, ABC Legal uses a three-role architecture made up of an Initial Agent, a Harvester and a Tuner. These are separate agents that share one workspace, one environment and one credential vault, but each runs on its own schedule. Together they turn Slack messages into versioned, human-approved changes to the agent.